A platform engineer feeds review results into an internal dashboard by scraping formatted text with regular expressions. His CI job also has a tight time slot, so he needs a cap on waiting.

Two flags on Claude Code's `claude ultrareview` subcommand, which runs the research-preview ultrareview cloud review from scripts, handle both needs. `--json` prints the raw `bugs.json` payload in place of the formatted findings, so his parser can read structured output. `--timeout <minutes>` sets the maximum number of minutes to wait for the review to finish; without it, the limit is 45.

```bash
claude ultrareview 1234 --json --timeout 20
```

Reviews typically take 5 to 15 minutes. If the timeout elapses, the subcommand exits with code 1 and the findings never reach the terminal, so he should leave some margin.